**How an "approved" result can arrive with no approver**

A custom tool result that reads as an approval may never have come from a person. In Claude Managed Agents with async tools (beta, header `managed-agents-2026-04-01`), the agent's own script can supply it. The self-hosted sandbox has a specific route: whatever code has use of the worker's credential is able to submit the result. More generally, whatever the environment, a script can do so when one of its calls has use of a credential that the API takes for `user.custom_tool_result`. For this reason the result cannot serve as evidence of consent.